A code-review service has many customer teams, each with its own GitHub credentials. The developer's first idea is to clone the agent once per team and paste that team's token into each copy.

Claude Managed Agents (beta) makes the cloning unnecessary, because its MCP connector splits configuration for Model Context Protocol (MCP) servers into two steps. At agent creation, you declare each server by name and URL and supply no authentication tokens. At session creation, you supply authentication by referencing a vault, a collection of credentials registered ahead of time and identified by ID. With the Python SDK, given an existing agent, environment, and vault:

```python
session = client.beta.sessions.create(
    agent=agent.id,
    environment_id=environment.id,
    vault_ids=[vault.id],
)
```

Secrets stay out of the reusable agent definition, and each team's session authenticates with its own credentials.